An online school's grading assistant follows an uploaded rubric that teachers keep revising. The developer wants the live agent to hold to one edition through the term, while a test agent tries the newest one. She considered uploading a duplicate rubric for each purpose.

One skill can serve both agents. In Claude Managed Agents (beta), the rubric is a custom skill, and each entry in an agent's `skills` array accepts an optional `version` field (`Version` in C# and Go). It either pins a specific version or takes `latest`. Omitting it means `latest`, so the live agent needs an explicit pin.

The test agent's entry in Python can be:

```python
{
    "type": "custom",
    "skill_id": "skill_01AbCdEfGhIjKlMnOpQrStUv",
    "version": "latest",
}
```

The field applies to Anthropic's pre-built skills, such as `pdf`, as well as to custom ones.